The rules for a music-notation app's audio-research bot and the words "go, cover last week" sit in the same paragraph, and its developer edits that paragraph nervously whenever either part changes.

Field monitor, a Claude Managed Agents quickstart for weekly briefs on a technical topic, keeps the two apart. Standing instructions go in the Markdown body of `agent.md`, the agent definition: which sources to search, how to cluster findings, what counts as signal, and writing the digest to Notion. The trigger for each run goes in the deployment file, as a `user.message` under `initial_events`:

```yaml
initial_events:
  - type: user.message
    content:
      - type: text
        text: |-
          Run your scan for the past 7 days and write this week's digest.
```

With this split, the developer changes research habits by editing `agent.md` and changes the kickoff wording by editing the deployment.